**Q: I was browsing anthropics/oncall-kit on GitHub and found a thread called INC-2025 about a runner outage. That's a made-up example, not a real incident, right?**

Right, it's invented. The anthropics/oncall-kit repository includes fictional incident threads as test fixtures, meaning sample data for testing. This one is `test-fixtures/corpus/threads/INC-2025.md`, and its heading carries the label "FICTIONAL — test fixture".

The file simulates a chat thread dated 2026-06-05. At 14:38 alerts-bot reports `runner-capacity` firing. A responder, Mel Ortiz, rules out cloud quota, then checks `runner.available` by pool, autoscaler logs, `kubectl get nodes | grep NotReady`, and node image and driver versions. The root cause is a kernel update that broke cgroup limits on one pool. Mel rolls back the node image and resolves at +55m, with metrics back to baseline.